**Q: I trade government bond futures. Does Anthropic's financial-services repo have anything for analyzing the basis between a future and its deliverable bonds?**

A: It does. The `/analyze-bond-basis` command belongs to the LSEG Financial Analytics Plugin, a partner-built plugin in the GitHub repository anthropics/financial-services. The command analyzes the bond futures basis. It prices the future, identifies the cheapest-to-deliver (CTD) bond, computes the gross basis and the net basis, and works out the implied repo rate. With those results it assesses basis trade opportunities. It is one of eight commands in the plugin, which packages LSEG's financial analytics MCP tools into workflows that chain several tool calls together. The command file sits at `plugins/partner-built/lseg/commands/analyze-bond-basis.md`.